**Q: Are there situations where Anthropic's `/legal-response` command avoids a templated reply no matter what kind of inquiry it is?**

There are eight. The legal-response skill in Anthropic's Legal Productivity Plugin calls them universal escalation triggers: conditions, applying to all inquiry categories, under which Claude is told not to generate a templated response.

- The matter involves potential litigation or regulatory investigation.
- The inquiry comes from a regulator, government agency or law enforcement.
- The response could create a binding legal commitment or waiver.
- The matter involves potential criminal liability.
- Media attention is involved or likely.
- The situation is unprecedented, with no prior handling by the team.
- Multiple jurisdictions are involved with conflicting requirements.
- Executive leadership or board members are involved.